Claude Tag, the Anthropic product that places Claude in a Slack channel, does not wall conversations off from each other. Anthropic described two consequences in its August 13, 2026 announcement. An update that someone posts lands in the right workstream, and when two investigations turn out to be the same bug, Claude makes that connection.